A product manager comparing Haiku models might ask two questions about Claude Haiku 4.5 that token prices cannot answer: how was the model tested for safety, and what was decided about deploying it? Both topics, safety evaluations and deployment decisions, are the subject of one document specific to this model version. That document is the Claude Haiku 4.5 system card, available at https://www.anthropic.com/claude-haiku-4-5-system-card.